To keep the opening request lean, the developer of a sports-statistics chatbot loops over her tool list and marks every entry as hidden until needed. The Claude API answers with a 400 error whose message mentions `defer_loading`.

Setting `defer_loading: true` keeps a tool out of Claude's context until a message or tool search result refers to it. A request that uses the setting must also declare at least one tool that isn't deferred, or it can get this error.

The repair is to choose a tool the chatbot can offer from the start, such as a team lookup, and declare it without `defer_loading: true`. The rest can stay deferred.

She should make that choice on the first request. On models with preserved thinking, turning `defer_loading` on or off counts as changing `tools`, which can make Claude's earlier thinking in a running conversation invalid.